# Writing to the Anthropic account team about a hidden comment

One refusal on the Security posture page in claude.ai calls for a message to your Anthropic account team as the first step, ahead of any clearing. It reads roughly: "This control's attestation has a comment that this page no longer shows for your organization." An attestation is the value a member saves on a control.

Confirm the match before you write, since wording and language can vary. This message shows up only once you click **Attest** in the dialog box, with no notice on the attestation earlier. If a message is already on the attestation and **Attest** cannot be clicked, you are looking at the other refusal, about a comment that couldn't be loaded.

An example note:

> The Security posture page refused my save after I clicked **Attest** and said it no longer shows the attestation's comment. We have not retried or cleared. The attestation's end date is March 14.

The note cannot quote the comment. Some organizations' data-handling settings prevent saving comments, and an earlier comment stays stored but hidden from the page, the downloaded report and the Compliance API alike.

"Not retried" covers your colleagues too. A reload does not lift this refusal, which can reach every member who can attest, Owners included. A repeat attempt is also risky: the page sometimes accepts it, and the comment can then be deleted without ever being displayed.

The date is worth tracking because it keeps approaching while you wait. If it arrives first, the attestation ends, Anthropic retains both it and the comment, and the refusal stays in place.